**Choosing among 5, 6 and 9 for a Zoom webinar**

Whether a Zoom webinar repeats, and whether it follows a schedule, determines which number describes it. A recurring webinar with a schedule, held at a fixed time, takes 9. One that recurs without a schedule, with no fixed time, takes 6, and a single webinar takes 5. These three numbers are the webinar type values listed by the Zoom plugin's REST API webinars reference, in the partner-built part of the anthropics/knowledge-work-plugins repository.